High-school debaters paste their rebuttals into a coaching app, and Claude replies with advice on where the argument is weak. The developer has drafted four grading checklists, and the head coach rejected each one: a reply can tick every box and still misjudge the argument.

This calls for a human spot-check, the grading method for Claude app outputs where even a rubric (a written list of criteria) is hard to write. A question like "does this legal brief demonstrate sound reasoning?" belongs to the same class. The developer picks a small, curated subset of cases and has the coach grade them by hand. A handful of such grades may be worth more than a hundred produced by a model judge. The cost is frequency: each run needs the coach's time, which limits how often the eval can run.